**The `computer-toolset` quickstart**

`computer-toolset` is a directory in Anthropic's claude-quickstarts repository. It contains a minimal driver for the computer toolset, the beta SDK class through which Claude operates a desktop, and it comes in Python and TypeScript versions. The example reaches the desktop over VNC. It isn't production code, so treat it as a reference for writing your own driver. The recommended starting point remains a driver built by a partner.

Location: https://github.com/anthropics/claude-quickstarts/tree/main/computer-toolset